# Captions as a Post-Production Step in the quickdesign Skill

The quickdesign skill, found in the anthropics/claude-plugins-community GitHub repository, guides Claude in using the QuickDesign command-line tool to make ad creatives. One of its rules concerns burned-in captions, meaning text drawn permanently into the video frames. For UGC (user-generated-content style) ads, the skill says these captions always come after generation, from the command `quickdesign video subtitle`.

That command calls the fal-ai/workflow-utilities/auto-subtitle endpoint. ElevenLabs ASR (automatic speech recognition) listens to the video's actual audio and produces timing for each word, and libass then renders the styled captions onto the picture.

The alternative would be to ask the video model to draw captions itself through the prompt, and the skill forbids this for Seedance, a video model that the QuickDesign CLI offers as Seedance 2.0. By the skill's account, subtitles that Seedance derives from a prompt are hallucinated: sentences come out partial, words are paraphrased, and the timing is wrong. Captions built from real ASR on the generated audio follow what was spoken.

Four kinds of request call for this step:

- burned-in captions on a UGC reel or on TikTok or Reels content;
- karaoke-style highlights that move word by word;
- transcription in multiple languages with custom font or color styling;
- a text overlay that matches the spoken audio.

Order matters when an ad is built from several generated segments. Claude is told to generate the video clean, without Seedance subtitles, and to caption only the final concatenated file. A single pass over the joined video keeps timing continuous, so the captions do not restart at each cut between segments.